Before any model swap, the maintainer of a garden-design planner fills in a short upgrade checklist. One line asks whether the new model comes with account-level conditions beyond its ID and price. For the move to `claude-fable-5-2`, the answer is yes.

When Claude Fable 5.2 and Claude Mythos 5.2 launched on November 9, 2026, both models required 30-day data retention. Neither was available under zero data retention, with one exception: cases expressly authorized by Anthropic.

The maintainer therefore checks which retention arrangement the organization uses. If it operates under zero data retention, Claude Fable 5.2 cannot simply be dropped in, and express authorization from Anthropic is needed first. Choosing `claude-mythos-5-2` instead would not avoid the condition, because the same 30-day requirement applied to it at launch.